Raising the effort on a Claude Opus 5 request that has thinking switched off can turn a working call into a 400. Picture a PHP job that ran fine with no effort specified, so the model's default of `high` applied. Someone then moves it up to `xhigh` or `max`, and the Claude API rejects it. The conflict is with `thinking: ['type' => 'disabled']` in the Anthropic PHP SDK call, a value that Claude Opus 5 takes only when effort is `high` or lower.